Every time Priya starts a chat about her protein work, she retypes the same background paragraph. On Fridays she skims journal listings by hand. When a new model is announced, she tries a few random questions and cannot say whether it improved.

In AI Fluency for Scientists (beta) on Claude Academy, learners build three things that replace those routines. The first is a workspace where Claude already knows their research, so they stop explaining it. The second is an agent, an AI that is handed a whole workflow, which finds the new papers in their field and reports every week. The third is a five-task benchmark, a repeatable test that shows whether a new model is better at their own work.